`cost_type` names the kind of cost on a result item from the Claude API's legacy `GET /v1/organizations/cost_report` endpoint. It takes one of four values: `"code_execution"`, `"session_usage"`, `"tokens"` or `"web_search"`. Both `cost_type` and `description`, the text describing the cost item, are `null` unless the request groups by `description`. With that grouping in place, an item can include:

```json
{
  "cost_type": "tokens",
  "description": "Claude Opus 5.5 Usage - Input Tokens"
}
```